**Briefing for a participating trial site**

This briefing summarizes what a site can expect under the NIH/FDA Phase 2 and 3 protocol template that ships with the clinical-trial-protocol skill in Anthropic's healthcare GitHub repository. Items drawn from example text may be customized in a given protocol.

**Purpose of monitoring.** The template has sites monitored so that participants' rights and well-being are protected, so that reported data are accurate, complete and verifiable, and so that conduct complies with the currently approved protocol and amendments, International Conference on Harmonisation Good Clinical Practice (ICH GCP), and applicable regulatory requirements.

**The site's own procedures.** Clinical and laboratory sites should each hold quality management Standard Operating Procedures (SOPs). These describe how data, and biological specimens when applicable, are evaluated for protocol compliance, ethical standards, regulatory compliance and accuracy against source documents. They also identify the documents reviewed, such as case report forms (CRFs), clinic notes, product accountability records, specimen tracking logs, questionnaires and audio or video recordings, along with who reviews them and how frequently.

**Data queries.** In the example text for Section 10.1.8, each clinical site carries out internal quality management described in an individualized plan. Quality control (QC) starts at the data entry system, QC checks run on the database, and sites are told of missing data or anomalies for clarification or resolution.

**Monitors and access.** The same example has monitors follow written SOPs to verify compliance with the protocol, ICH GCP and applicable regulatory requirements, for instance Good Laboratory Practices (GLP) and Good Manufacturing Practices (GMP). The investigational site gives direct access to all trial-related sites, source data/documents and reports. That access serves monitoring and auditing by the sponsor and inspection by local and regulatory authorities.